A vendor manager at a manufacturing group has been asked to shrink the company's Claude headcount after two departments merged. The company's Claude Enterprise plan is sales-assisted, and he has spent an afternoon clicking through settings in search of a way to lower the number.

A conversation is what he needs. On sales-assisted Claude Enterprise plans, changes to the seat allocation, such as removing seats, are discussed with the organization's account manager. The seat allocation is the total number of seats on the plan.

Removing the departed employees from the organization wouldn't achieve his goal, because that only frees their seats for other people while the allocation and the bill stay the same. Self-serve Enterprise plans work differently: seats there can't be removed during the annual term, and reductions apply only at renewal.